Someone who wants to discuss openly a problem that the Model Context Protocol (MCP) should address, and help describe it clearly, is looking for an MCP Interest Group. Someone who wants to build a concrete solution, by producing an implementation or a Specification Enhancement Proposal (SEP, a proposed change to the specification), is looking for an MCP Working Group. The project organizes its collaboration and contributions around these two kinds of group.